**Do Claude Managed Agents session budgets work with any model? I have a main agent, a few roster agents it delegates to, and an advisor.**

Every model involved needs a list price, since a session budget caps cost measured at public list rates. Creating a budgeted session returns a 400 if the agent uses an unpriced model. The check extends to every roster agent, including the advisor's model. The situation can also arise later: if a running budgeted session's usage comes to include a model without a list price, attempts to change the budget are rejected. In that case removing the budget is how you resume, and a removed session budget can't be added back.